On Windows, a Claude Code registry policy stored under `HKCU` has its settings replaced when a developer signs in to a Claude Desktop third-party (3P) organization that uses the Enterprise Admin Console. Only `cleanupPeriodDays`, the retention period, survives. Such a policy doesn't take priority over the console, and neither does the configuration profile that administrators deploy for Claude Desktop. What does take priority is a `managed-settings.json` file, a macOS MDM profile for Claude Code, or a Windows registry policy that isn't under `HKCU`. Those are the computer's Claude Code managed settings.